Search agents and coding agents depend on the model actually invoking the tools they provide. With Claude Opus 4.8, the amount of tool use in those two kinds of work is tied to how much intelligence the developer dials in relative to token spend. Tool usage rises substantially once that dial, the effort parameter, is set to `high` or to `xhigh`, the extra high level.